**Q: What does the readiness matrix in Anthropic's retail AI guide measure?**

The matrix in Anthropic's Enterprise AI Transformation Guide for Retail scores eight dimensions of a retail organization:

1. Executive commitment
2. Customer data infrastructure
3. Omnichannel integration
4. Merchandising and planning systems
5. Peak season resilience
6. Brand and content governance
7. Vendor and partner ecosystem
8. Store technology readiness

Each dimension receives a score from 1 to 6, and the scores fall into three levels. A 1 or 2 is "Building foundation," a 3 or 4 is "Growing capability," and a 5 or 6 is "Transformation ready." A retailer records its own score for every dimension before its first AI pilots.